**How CMEK, HIPAA, and Zero Data Retention affect publishing from Claude Code**

An organization with customer-managed encryption keys, or CMEK, starts with publishing from Claude Code to claude.ai switched off, and an Owner must enable it for the organization before members can use it. Having Zero Data Retention or HIPAA enabled means the organization policy requirement isn't met, so pages can't be published. These two checks, encryption keys and organization policy, are among the conditions for Claude Code artifacts.